**Comparison: seven Claude for Small Business integrations, as their partners describe them**

Claude for Small Business connects Claude to tools that owners already run on. Each description below comes from the partner's own statement, published with Anthropic's fall release.

| Partner | Area | What the partner says it does |
|---|---|---|
| Zoho (Zoho CRM, Zoho Books, Zoho Desk) | Sales, finance, support | One question gets an answer that draws on all three products, covering stalling deals, overdue invoices, and tickets that need a reply today. |
| monday.com | Task follow-through | Items such as post-meeting action items are placed on the board with context, assigned to the right owner, and tracked for progress. |
| RingCentral | Conversation data | An after-hours voicemail or chat message becomes a qualified lead, with a reply drafted by morning. |
| Apollo | Prospecting | Its GTM (go-to-market) engine builds a ranked prospect list and drafts outreach for approval. |
| Wix | Websites | Its website builder and business platform let users build a site and manage their business where they already work. |
| Airwallex | Payments | Simple prompts accept payments, convert currencies to pay global suppliers, and manage cash flow. |
| MYOB | Business records | It helps ground insights and actions in the financial and operational records a business already relies on. |

RingCentral and Apollo approach leads from different starting points. The RingCentral example begins with a message that has arrived, while Apollo begins with the owner describing once who they sell to.

Two statements address who benefits. RingCentral's says "Every RingCentral customer gets that," and MYOB's refers to Australian and New Zealand businesses.